Being able to install and sign in to a product under a Claude Enterprise plan doesn't always mean that the plan's HIPAA-ready offering applies to it. For organizations whose Enterprise plan is HIPAA-ready, the terminal-based coding tool comes with each member's seat while falling outside that offering's coverage. The tool with this exception is Claude Code.